**Half our services reach Claude via `/v1/chat/completions` and we have a tracing destination on Full content. Will prompt text from those services land in our collector?**

Yes. On December 15, 2026, API tracing for the Claude API was extended to the OpenAI-compatible endpoint, `POST /v1/chat/completions`. Requests to it started producing a span named `anthropic.chat.completions.create`. A destination set to Full content also receives the prompts and responses of these requests, so your collector gets that text as well as the spans. To find this traffic in your tracing tool, search for the `anthropic.chat.completions.create` span name.